**Avoiding extensive relabeling when a moderation rule changes**

Imagine an application whose moderation rules get revised or extended after launch. If the system rests on traditional machine learning, making that change takes much labor and much data. A team that anticipates evolving policies for user-generated content can use Claude, Anthropic's large language model, which easily adapts to new or modified rules and does not need training data to be extensively relabeled.